A copy editor at a small publisher asks a model to pick the better of two blurbs, always pasting the current draft first and the new one second. One slot keeps winning, whatever text sits in it.

This is position bias, one of the LLM-judge biases listed in the audit checklist of the eval-audit-and-sweep skill, from Anthropic's "Picking the Right Model" workshop in the cwc-workshops repository. An LLM judge is a model used to score other outputs. According to the checklist, judges that compare two responses side by side systematically favour one position regardless of content. It gives two ways to control for this. The first is to randomise the A/B order for each example. The second is to score each pair twice with the positions swapped and average the results. Either lets the editor keep a fixed order from deciding the outcome.